**A decision to make when a workspace starts using your bucket**

One choice stays open after your Amazon S3 bucket and its KMS key are set up for Enterprise Frontier Safeguards (EFS), which is in beta. A workspace can use customer-owned storage without any further key, since none is required. Anthropic's advice is nevertheless firm in favor of adding one, and the decision turns on what the extra key provides beyond the KMS key that the bucket already has. The optional, strongly recommended addition is a customer-managed key.